Elena's overnight reporting job at a real estate firm has used up the day's Zoom allowance. Short retries are pointless, so she needs code that waits for the reset or fails clearly.

The `callZoomAPI` backoff example in the Zoom plugin's rate limiting guide, from Anthropic's knowledge-work-plugins repository, does that. Inside its retry loop, a 429 response carrying a `Retry-After` header is treated as a daily limit:

```javascript
const retryAfter = response.headers.get('Retry-After');
if (retryAfter) {
  const waitMs = new Date(retryAfter) - Date.now();
  if (waitMs > 0 && waitMs < 86400000) {
    await sleep(waitMs);
    continue;
  }
  throw new Error(`Daily rate limit hit. Retry after ${retryAfter}`);
}
```

`Retry-After` holds an ISO 8601 datetime, so subtracting the current time gives the wait in milliseconds. The code sleeps and retries only if that wait is positive and under 86,400,000 ms, or 24 hours. Otherwise it throws the daily rate limit error.